"Confirm Lifecycle Order" is step 3 of the Video SDK Web runbook in the Zoom plugin, a Claude plugin for Zoom integrations. It sets out four stages for a Zoom Video SDK Web app:

1. Initialize the SDK client/context and register event listeners.
2. Generate or fetch the session token from the backend.
3. Join the session and establish media streams.
4. Handle participant, media and control events during the active session.